**Q: My on-demand compaction call on the Claude API came back with a summary block. What do I do with my message history now?**

With on-demand compaction (beta `compact-2026-09-04`), the first request after the `compaction` block arrives is the one that adopts it. Drop exactly the messages you sent to the compaction request from the front of your history. Then put the block first, as an `assistant` message of its own. The API also accepts the block as the first content block of the first kept message.

Everything you appended since sending the compaction request stays where it is, thinking blocks included. That thinking keeps verifying, meaning it still passes the check that the conversation before it is unchanged. Send the beta header on every request that carries the block.